**Q: I'm contributing to Anthropic's Ruby SDK and a type signature is fighting me. How do maintainers feel about loosening types to get a change through?**

The CLAUDE.md contributor guide in the anthropic-sdk-ruby repository puts type safety first. It names three shortcuts: downgrading a file's `# typed:` sigil (Sorbet's per-file strictness marker), widening a signature to `T.anything` or `untyped`, and comparing enum values as bare strings. Each is occasionally necessary, the guide concedes, but usually signals that the code should be restructured. The preferred approach is to narrow by class, keep the YARD `@param` and `@return` tags and the rbi/rbs types precise, and let the SDK's converters do the coercion.